A consulting firm's analysts set Cowork to prepare recurring market summaries in the cloud. A developer building a review dashboard tries to work out which conversation came from which recurring job by matching start times against a calendar, and the matches break whenever two jobs overlap.

The Compliance API offers a direct link. For Claude Enterprise, runs of Cowork scheduled tasks in the cloud appear as remote sessions, returned by the remote session endpoints to a Compliance Access Key with `read:compliance_user_data`. Each run has the same owner as its task. The session's `scheduled_task_id` field, part of the metadata from the list endpoint, identifies the task whose run started the session.

Grouping sessions by `scheduled_task_id` gives the dashboard one history per recurring job, and the owner shows which analyst's task it was.